Sessions that share nothing start from zero each time, so the "Ship Your First Managed Agent" workshop mounts persistent folders into the session, with either read-only or read-write access. On Claude Managed Agents these folders are memory stores. Working three pages at once calls for a team instead of one agent: a coordinator keeps a roster of agents, and every one of them runs as a thread. The workshop's name for that arrangement is multiagent.